`managedMcpServers`, the Claude Code key (v2.1.259 or later) that lists remote MCP servers an organization provides to its users, gets special handling when it arrives through server-managed settings on a machine that has those settings cached. Claude Code withholds the cached copy of the key until the server confirms the settings for the current session, and MCP servers load only after that wait. A failed confirmation doesn't end the session: it continues without the provided servers, and `/status` reports them as withheld. Gateway sign-in is exempt from this delay.